Updating a memory in Anthropic's beta API for memory stores does not always leave a new record. If the update changes nothing, no record is added for that memory. If the memory does change, one record is added for that change. These records, added one per change, are called memory versions.